Time limits in an async tool loop on the Claude Messages API are the application's decision, and there are three. One caps the slow background work itself so that every call ends. Another caps a single held `wait` call. The third caps the waiting after Claude ends its turn, and it should exceed the slowest tool's running time. Anthropic's Python tutorial picks these values for the last two:

```python
MAX_WAIT_SECONDS = 600
MAX_IDLE_SECONDS = 1800
```

When real slow work replaces the tutorial's stand-in, the cleanup code must still be able to stop it, child processes included.